**My pod authenticates to the Claude API with Workload Identity Federation, and Kubernetes keeps rotating the projected service account token. I assume I need a background job that rereads the file and fetches a new Anthropic token?**

No such job is needed. The Anthropic SDK rereads the projected token from disk each time it performs an exchange, and it renews the Anthropic access token on its own. This behavior depends on the federation variables being present in the pod's environment: `ANTHROPIC_IDENTITY_TOKEN_FILE` pointing at the mounted token, plus `ANTHROPIC_FEDERATION_RULE_ID`, `ANTHROPIC_ORGANIZATION_ID`, `ANTHROPIC_SERVICE_ACCOUNT_ID` and `ANTHROPIC_WORKSPACE_ID`. Kubernetes does the other half: the `serviceAccountToken` projection replaces the JWT at the mount path before `expirationSeconds` runs out.